Fast mode rate limits on Claude Platform are counted apart from standard rate limits. Fast mode, the premium option for more output tokens per second, has a dedicated limit, with two details to remember. Claude Opus 5.5 and Claude Opus 5.6 share a single fast mode rate limit on platforms where both models have fast mode. And on Claude Models on Google Cloud (Google managed), Google Cloud is the party that manages rate limits and quotas.